**The Claude for Government service hostname**

The Claude for Government service hostname is provided to each agency during onboarding, and Claude Desktop reaches it for configuration and model inference. Sign-in has wider requirements because it happens in the user's default browser. That browser must reach three destinations: the same service hostname, the Claude for Government sign-in service (a separate host that the agency's Anthropic representative provides), and the agency's identity provider.